**Decision guide: simulators, real devices and what each misses**

Manual testing is one step in the loop that, according to Anthropic's article "Build responsive web layouts", most developers follow: write base styles, add media queries for common breakpoints, test across devices, fix what breaks, repeat. The article says the loop works but is slow and still lets edge cases through, with failures typically appearing in late-stage testing or in production. Each testing tool has known limits.

**For an approximation at common sizes, use a browser simulator.** Chrome DevTools has a responsive design mode with common device dimensions. It is useful, but it does not perfectly replicate actual devices. Touch targets that seem adequate on a desktop often feel cramped on a phone. Notches, dynamic toolbars and soft keyboards change the viewport height in ways that can cause problems a simulator misses entirely. A fixed-position footer may look fine in Chrome's device emulator and still cover important content once the iOS Safari address bar expands.

**For real-world rendering, test on physical phones and tablets.** Device testing catches many rendering issues, but it takes time. Checking every layout change on six or eight devices adds friction to development, and even that cannot cover every edge case among the hundreds of device and browser combinations that users have.

**To locate a known break, return to responsive design mode.** Dragging the viewport width reveals the exact pixel at which the layout fails, after which the developer inspects elements, computed styles and parent container constraints. The cause may be several properties acting in combination rather than one rule. Any fix then has to be re-tested at multiple widths in case it introduces issues elsewhere.